The Quizlet plugin for Claude generates flashcards that can be studied in two places. Its Claude marketplace listing says a student can review the cards within Claude, or open the full set in Quizlet to use different study modes. The listing names two situations for this: cramming for an exam, and doing a quick review between classes. It describes the flashcard generation as instant.